**`tool_use_limit_reached_error` and cut-off tool calls**

`tool_use_limit_reached_error`, a `session.error` type in the Claude API's beta Managed Agents sessions, covers two limits. Besides the cap on tool-use rounds, there is a limit on model responses in a row that each request a single tool call and are cut off before the call is complete. The cutoff comes from the model's output limit or its context limit. None of those incomplete calls runs. The error's `message` shows whether this limit or the round limit stopped the turn.